**Did Claude Code get lighter on CPU, memory and disk?**

*We run SDK sessions with lots of MCP tools and long, edit-heavy jobs. Was there a release that targeted the overhead?*

Claude Code 2.1.208 (July 14, 2026) made three reductions that fit your setup. For CPU, it cached tool-pool assembly in print/SDK sessions with many MCP tools, which cut per-tool-call overhead and gave up to 7x faster tool rounds at high tool counts. For memory, it bounded the file edit read cache to 16 MB instead of pinning up to 1,000 full files. For disk, it pruned superseded file-history backups, which bounded checkpoint disk usage and made session transcripts up to 79x smaller in edit-heavy sessions. The 7x and 79x figures are upper bounds.